Keeping monthly Claude API costs under a figure of your own choosing is possible as long as that figure does not exceed your usage tier's cap. A Start tier organization, whose cap is $500 USD, could enter $200 but not $600. The amount is typed in after clicking **Set limit** or **Adjust limit** next to **Monthly spend limit**, which is found at `platform.claude.com/spending/spend-limits`, under Spend limits in the Claude Console.